# How to prepare a repository and a workflow for Claude Code

These steps set up Claude Code so that it knows your project, repeats your team's routines, and tells you when long work is finished.

## 1. Generate and extend `CLAUDE.md`

Run this command in Claude Code:

```text
/init
```

It generates a `CLAUDE.md` file, which is where you teach Claude Code about the repository. Add three kinds of information to the generated file:

- the conventions your project follows
- the commands that run your tests
- any directories that should not be modified

## 2. Save a repeated workflow as a skill

A skill is a reusable workflow written in plain Markdown. Save it as a `SKILL.md` file inside `.claude/skills/<name>/`, and Claude Code gains a `/name` skill that the entire team can use. A routine that runs tests and lint before committing, named `ship`, would live here:

```text
.claude/skills/ship/SKILL.md
```

Colleagues then invoke it as `/ship`.

## 3. Get notified when long tasks finish

Watching the screen during a long-running task is unnecessary. Configure a Stop hook, the Claude Code setting used for this purpose, so that you receive a desktop notification when the task completes.

## 4. Check details before you circulate instructions

These techniques come from the Claude Code champion kit, Anthropic's guide for engineers who help their teammates adopt the tool. Claude Code is updated frequently. If you plan to distribute the kit's material inside your organization, first verify version-specific details against the official documentation at code.claude.com/docs.